**Q: Which numbers can be typed straight into a comps sheet under the anthropics/financial-services comps-analysis skill?**

A: Only raw input data. The comps-analysis skill, which guides Claude in building comparable company analyses, allows hardcoded values (numbers entered directly instead of calculated) solely for inputs such as revenue, EBITDA and share price. A condition comes attached: every one of those hardcoded cells must get a cell comment stating where the figure came from. Anything derived from the inputs, such as a margin, a valuation multiple or a statistic, falls outside that allowance and has to be an Excel formula that references the input cells.